After a weekend hackathon, a crossword-generator team wants to throw out the notes its prototype agent accumulated. One teammate assumes the change history will stay behind, as it does when a single note is removed.

That holds for a memory but not for a whole store. In Claude Managed Agents memory stores (beta), versions are the immutable snapshots written on each change, and they belong to the store. Deleting one memory leaves its versions in place. Deleting the store is permanent and removes every memory and every version in it:

```
DELETE /v1/memory_stores/{memory_store_id}
```

The SDK methods are `client.beta.memory_stores.delete()` in Python and `client.beta.memoryStores.delete()` in TypeScript. Any history worth keeping should be exported through the API beforehand. If the team only wants to stop using the notes, archiving makes the store read-only instead, though archiving is also one-way.